The attach call for a customer-managed encryption key (CMEK) on Claude Platform on AWS doubles as its validation. Attaching the AWS KMS key to a workspace performs an encrypt/decrypt round, and no separate validation step exists. A key policy problem therefore appears at attach time rather than at registration. Keys are registered and attached in the Claude Console, or through the external key endpoints, which IAM actions authorize.